**Decision guide: how much supervision does a Claude connector tool need?**

A custom connector gives Claude tools from a remote MCP (Model Context Protocol) server, and Claude can invoke them during a conversation. Use these questions to decide how closely to watch each one.

**What can the tool do?** The server's developer decides. A tool might read data from the connected application, create, modify, or delete data there, or act on your behalf. Claude's reach is limited to resources you have given the server permission to access. Within that limit, stay aware of the actions Claude takes and make sure they have no destructive or unintended effects.

**Do you trust it to run unsupervised?** If you trust both the server and the tool that far, "Allow always" is an option on the tool approval request. If not, leave it unclicked and review Claude's approval requests carefully.

**Has the tool stayed the same?** Server developers may update tool behavior unexpectedly, which can lead to unintended or malicious behavior. Keep monitoring for changes after the initial setup.

**Are you about to use Research?** Research is the Claude feature that investigates a query in depth across hundreds of internal and external sources. While it runs, Claude can call connector tools automatically with no further approval. Before starting, disable tools that can take write actions in external applications, read the approval request so you know which tools you are permitting, and consider the impact of a large number of requests reaching your connectors.